**Onboarding one more Entra tenant to Claude API federation**

An issuer registered for one Microsoft Entra tenant does not extend to the next. Each tenant has its own issuer URL, and an OIDC discovery document is published there, which is why discovery is the mode to use. For a new tenant with v2.0 tokens, create a separate Anthropic federation issuer with these two fields, through either the Admin API or the wizard in the Claude Console:

```json
{
  "issuer_url": "https://login.microsoftonline.com/<TENANT_ID>/v2.0",
  "jwks": { "type": "discovery" }
}
```